An esports league lets the server weigh each action of its bracket-management agent. A developer designing the results table finds the verdict in two places on every event and plans two columns, plus a mandatory third for the explanation.

One verdict column is enough. With the `auto` permission policy in Claude Managed Agents, a tool-use event's `evaluation` object looks like `{"type": "auto", "evaluated_permission": {"type": ..., "reason_code": ...}}`, and that nested `type` always equals the top-level `evaluated_permission` string on the same event.

The explanation column must be optional. A `reason_code` comes with `ask` and `deny` outcomes, while a built-in tool call that the server judged safe and ran carries none:

```json
{
  "type": "agent.tool_use",
  "name": "read",
  "evaluated_permission": "allow",
  "evaluation": { "type": "auto", "evaluated_permission": { "type": "allow" } }
}
```

The nested value is an object and the top-level one is a string, despite the shared name.